Partial match is the second step of the prerequisite fallback chain in the math reference of Anthropic's `k12-lesson-differentiation` skill. It draws on the closest Common Core prerequisite standard or standards plus their learning components, defined as the standard broken into smaller sub-skills. Because the teacher's framework has no exact equivalent, Claude presents the standard as a CCSS proxy. The learning components are then used to pick the specific prior sub-skill that the Below-tier scaffold, for students below proficiency level, builds from.